**Q: I've been reviewing triage drafts from the claude-for-legal AI governance plugin for a while and keep seeing `[verify]`. Which kinds of citations earn that tag?**

The use-case-triage skill in Anthropic's ai-governance-legal plugin reserves `[verify]` for citations from the model's own knowledge that are real but should be verified. It lists these kinds:

- specific delegated or implementing acts
- regulator guidance
- standards
- effective dates
- thresholds
- post-2023 amendments

The tag is one of three model-knowledge tiers. The other two are `[settled]`, for stable, well-known references unlikely to have changed, and `[verify-pinpoint]`, for specific article numbers, annex references, subsection letters and paragraph numbers. If a triage classification depends on a regulator's guidance or an effective date that Claude recalled from model knowledge, `[verify]` is the tier the skill assigns.